**Spotting an invalid subagent or workflow agent limit**

A bad value in `CLAUDE_CODE_WORKFLOW_MAX_CONCURRENT_AGENTS` or `CLAUDE_CODE_MAX_CONCURRENT_SUBAGENTS` can be identified from the command line in Claude Code. The January 5, 2027 release, version 2.1.359, added a report that names an invalid value of either variable. A user who suspects that one of them is set wrongly gets that report by running `claude doctor`.